The Zoom plugin's reference flow for a Zoom Meeting SDK integration in Unreal attaches one signal to each of its four stages. Unreal Gameplay/UI is fed by player actions. The Unreal Wrapper, which adapts methods for Blueprint/C++, produces wrapper events. The Meeting SDK Core produces native callbacks, and Zoom services produce meeting state. This pairing is found in the Unreal Architecture page of the Meeting SDK skill, in the partner-built Zoom plugin for Claude within the anthropics/knowledge-work-plugins GitHub repository.